An Owner at a software company on a Claude Team plan wants to stop Claude Cowork from opening its own browsing panel in the desktop app. He hesitates because his developers use a browser in Claude Code and the sales team relies on Claude working in their Chrome tabs.

He can go ahead. The Built-in browser setting in Organization settings governs only the Cowork built-in browser. With it off, users can't open that browser and Claude can't use it. The setting has no effect on the browser in Claude Code or on Claude in Chrome, the extension his salespeople use.

The same boundary means that turning it off doesn't end all web use in Cowork. Claude in Chrome is managed separately, in Organization settings > Claude in Chrome.